**New here. If my strict tool calls and JSON answers from Claude Opus 5.6 are short, can I set the output limit just above their length? I'm using the Java SDK.**

Leave more room than that. With structured outputs or strict tool use, a Claude Opus 5.6 response can use more output tokens than it returns. Estimate the output that you expect, count thinking in that estimate, and set the limit to about twice that number. For example, if the answer and thinking together come to around 1,500 tokens, allow about 3,000.

The parameter is `max_tokens` in the API. It is `maxTokens` in the Java and PHP SDKs, and `MaxTokens` in C# and Go.